Two paths are open after a Messages API request sent from a `limited` Claude Managed Agents cloud sandbox has its fallback credit refused. The developer can move the call out of the sandbox, or can send the request again with the credit left off. This refusal arrives as status 400, except in best-effort mode, where it is not returned. Its message can be recognized because it includes `cannot be redeemed from a sandbox with restricted network access; retry without it`. Managed Agents is a beta product.